An SDK or the `ant` CLI should be on its latest version before you investigate a failed Claude Tag API call, so install that first. Next, inspect the error, which follows the standard Claude API error shape. For a status with several causes, the response can hold `error.details.error_code`; look that value up in the list of error codes. When no code is present, go by the HTTP status. The Claude Tag API is a beta for Claude Enterprise organizations only.